**Unified Claude in Claude Desktop**

Unified Claude combines chats and longer tasks into one experience. It is on by default in current versions of Claude Desktop. Admins who manage Claude Desktop 3P with the Enterprise Admin Console, the browser-based console that Anthropic hosts, can turn it off. Doing so turns off the Claude tab and doesn't affect Code.